A retired schoolteacher has an idea about when to buy and sell shares, and she can say it in a couple of sentences. She wants to find out whether the rule holds up, and in particular whether it works on stretches of market history other than the ones she had in mind when she thought it up.

QuanterLab, a plugin listed in the Claude marketplace on claude.com, is described as serving both parts of that goal. Its listing says users can "test trading rules in words," so her rule can stay in plain language, and "check them on years they never saw," meaning years of data the rules have not been exposed to. The plugin works through the user's QuanterLab account, so she would use her own QuanterLab account to do this testing.